Vibration readings from a wind farm arrive as long tables, and maintenance engineers want outliers flagged and a cleaned file to keep. So far the developer of their Claude-based assistant has Claude write a script, runs it on a laptop, pastes any error back into the chat, and repeats.

Claude Platform's code execution tool takes over that loop. It runs Python and Bash code in a sandboxed container, which lets Claude analyze data, generate files, and iterate on a solution. Here that means computing statistics on the readings, writing out the cleaned table, and revising the script when a run fails.

One version rule applies if the assistant also uses the `_20260209` or later versions of web search or web fetch. Any `code_execution` tool included alongside them must be `code_execution_20260120` or later, because the Claude API rejects older code execution versions in that combination.